# Worked example: capturing whole API bodies from Claude Desktop on 3P

An administrator of Claude Desktop on 3P (a third-party deployment) exports telemetry to an OpenTelemetry collector and wants complete request and response bodies. The `rawApiBodies` category of `otlpContentCapture` sends those bodies. The longest body the team has measured is about 200,000 characters.

**Step 1: compare with the default.** The key `otlpAttrMaxChars` (integer, 256 to 15,000,000, since version 2.31226.0) caps captured content in characters. Left unset, it is 61,440 in tasks and Code sessions, so a 200,000-character body would be cut. A request body that gets cut loses its newest messages.

**Step 2: pick a value.** The right setting sits just above the longest body, not at the maximum of 15,000,000:

```json
{
  "otlpContentCapture": ["rawApiBodies"],
  "otlpAttrMaxChars": 210000
}
```

In tasks and Code sessions, the new value also governs model responses and tool content. It does not apply to user prompts there.

**Step 3: size the collector.** The collector's request size limit should be a few times the longest body, so it needs room for several bodies of about 200,000 characters. An export that goes over the limit is refused, and all of the events in that export are lost, not only the oversized one.

**Step 4: check other surfaces.** The Claude add-in for Microsoft 365 counts any value above 32,000 as 32,000, so 210,000 gives it an effective limit of 32,000 characters. Had the key stayed unset, the add-in would have used 4,000.